**Q: Something's off with my Claude Code setup, but I can't tell whether it's the install, my settings, or a plugin. Is there a general health check?**

Yes. Open a Claude Code session and type:

```
/doctor
```

The `/doctor` command runs an automated check across four areas: your installation, your settings, your extensions, and your context usage. Where it finds a problem it can repair, it proposes a fix, and it applies that fix after you confirm. That makes it the right starting point when you can't yet name the category of the problem. Since `/doctor` runs inside a session, it needs Claude Code to launch. If the `claude` command won't start at all, run `claude doctor` from your shell.